Required plugins are a Team and Enterprise plan feature: administrators can require certain plugins for everyone in the organization. In Cowork, a required plugin installs automatically, so members don't need to find it in a marketplace. It displays **This plugin is required by your organization**, and members can't remove it.